# How to Schedule a Team Lunch and Announce It with Claude on Android

Claude on Android, on any Claude plan, can put an event on your calendar and draft the message that tells people about it. When Claude sees that a calendar or messaging feature would help, it offers on its own with a card or prompt in the chat, where you review the action and take it.

**Find a time and create the event**

1. Ask Claude to check your schedule. It requests calendar access if you haven't granted it yet.
2. Let Claude read the calendar and identify free slots.
3. Say "Schedule a team lunch for next Thursday at noon." Claude prepares the event details and adds the event. Repeating events work too, such as "Create a recurring workout session every Tuesday and Thursday at 6 AM."

Whether you can edit an event later depends on your ownership of that event.

**Send the announcement**

1. Ask for a draft, in the style of "Draft an email to my supervisor about the project update." Here you would ask for a message to your team about the lunch.
2. Read the preview that Claude shows.
3. Tap the message card to open your messaging or email app.
4. Review the pre-filled content and change anything you like.
5. Send it as you normally would.

A message can go through your default messaging app or a third-party app such as WhatsApp, Slack or Messenger. An email opens in the device's email app with its content already filled in. Claude has no direct access to your contacts, so check the recipients yourself before sending.